At month's end, an advertising agency on Claude Enterprise splits its Claude bill among client accounts by guesswork. Staff keep each client's work in its own claude.ai project, and the finance lead wants the split to follow real use.

The Usage and Cost Analytics API (beta) fits this job. In a Claude Enterprise organization, it breaks down cost and token usage by claude.ai project and project tag, which gives the agency a basis for charging each client back.

The agency's developer can answer other finance questions with the same API:

- **Attribution:** break spend down by workspace, API key, model, service tier, or the identity that made each request. Some dimensions, such as `api_key_id`, apply only to Claude Console organizations.
- **Top consumers:** rank results by tokens, requests or cost.
- **Trends:** split results into daily, hourly or per-minute buckets for dashboards and finance reports.